**Q: My Claude account still has the older memory setup, with Memory under Capabilities. How do I kick off an import from another AI provider?**

That's the legacy memory experience, which offers two starting points. You can go to Settings > Capabilities (Settings > Your Claude in the updated Settings layout), find the Memory section, and select "Import." You can also click "Get started" on the "Import memory to Claude" card on the home screen. Either route opens a flow with the recommended export prompt and a text box for pasting results. Memory imports aren't currently available for Enterprise plans on the legacy experience, and imports remain experimental.